"No account needed" is a label on some apps in Claude's list of connectable apps, or in chat suggestions, meaning an account with the app can be created while connecting. Click "Connect" or "Connect to Claude," select "Continue with Claude" (also on the app's page if it opens), log in if asked, review the request, click "Authorize," finish the app's sign-up steps, then allow Claude access on the app's permission page. The two approvals differ: the first tells the app who you are, the second lets Claude work in your account there. This beta flow works on the web and Claude Desktop, not Claude Mobile or Enterprise plans.